**Troubleshooting: a Claude API app on Claude Sonnet 5.5 answers differently from claude.ai**

*Symptom.* A teammate pastes the same question into claude.ai and into your application, which calls Claude Sonnet 5.5 through the Claude API. The two replies differ in tone or content, and you want to know what to compare.

*Check 1: the system prompt.* A system prompt is the set of standing instructions that a model receives ahead of the conversation. Anthropic publishes the one that Claude Sonnet 5.5 uses on claude.ai and the Claude apps in the Claude Platform release notes, at https://platform.claude.com/docs/en/release-notes/system-prompts/claude-sonnet-5-5. Read it next to the instructions that your application sends and note where they differ.

*Check 2: the model string.* Confirm which model your request names. On the Claude API, Claude Sonnet 5.5 is `claude-sonnet-5-5`. Amazon Bedrock uses `anthropic.claude-sonnet-5-5`, and Amazon Bedrock (bedrock-runtime) uses `global.anthropic.claude-sonnet-5-5`. If your configuration holds a string that you don't recognize, or you are unsure whether it is an alias or a pinned snapshot, open "Model IDs and versioning" at https://platform.claude.com/docs/en/about-claude/models/model-ids-and-versions. That page explains how model IDs, aliases, and pinned snapshots work. Keep in mind that Claude Sonnet 5.5 is a legacy model and Claude Sonnet 5.6 is the current Sonnet model, so verify that both sides of your comparison really use Claude Sonnet 5.5.

*Check 3: questions about safety.* When the difference leads you to ask how the model was evaluated for safety, the document to read is the Claude Sonnet 5.5 system card. It records the safety evaluations and deployment decisions for this model and is published at https://www.anthropic.com/document/claude-sonnet-5-5-system-card. Its name resembles "system prompt", but it is a separate document with a separate subject.